When enterprise tooling has installed the WFP filters of the Anthropic Sandbox Runtime (srt) under a custom sublayer on Windows, srt has to be told that sublayer's GUID. This is the only case that calls for the value; in any other setup it is left out, and the default fixed at compile time applies. The setting that carries the GUID sits in the `windows` configuration block and is named `windows.sublayerGuid`.